# Note to a new teammate: three ways a streamed turn ends early (Ruby)

Our chat service streams Claude's replies with `thread.stream(...)` on the Ruby SDK's thread helper. The helper manages a message thread, the Claude API beta that holds the conversation on the server so each turn sends only what is new. You will meet three early endings, and they need different handling.

The first is a response that stops with `pause_turn`. Resume it by sending nothing:

```ruby
thread.send_message()
```

The second is a stream that breaks partway through the response. The helper saves the finished blocks and whatever text had arrived, and its next turn sends the full conversation in a new create request. It makes no retry of its own. If you want the interrupted turn sent again, use the same empty `send_message()` call. If you go on from the partial reply and it ends in tool calls, your next message has to answer them.

One exception matters for our order-lookup flow, which uses a strict tool. With a strict tool or a JSON output format, never run tool calls from a dropped stream, and don't continue that thread. Start a new thread with a create request that omits the partial response and ends with your last message. The helper can keep the response, so check `thread.params`. If it ends with that `assistant` message, remove it from `messages` first.

The third ending is one we cause. Our handler stops reading once the stream shows `stop_reason: "refusal"`. The helper counts that as a refusal even though we left the rest of the stream unread. It keeps nothing from the turn, and the next turn opens a new thread. Send a rephrased message at that point.